**Q: Anthropic flagged a message for our organization to look at. How do we pull up the actual message through the beta Compliance API, and does the call need anything special?**

On the Claude platform, a flagged message of this kind is a review item, and Get Review Item retrieves it:

```
GET /v1/compliance/review/items/{item_id}
```

The endpoint returns the message that Anthropic flagged for your organization to review, including its request and its response. One condition affects how you make the call. If the message was recorded with a user profile, send that profile's ID in the `anthropic-user-profile-id` header.